**Q: `"mcp_servers": []` in `agent_with_overrides` gives a 400 on Claude Managed Agents. Empty lists are supposed to clear. What's wrong?**

Most likely the session's tools still point at a server you are removing. Clearing `mcp_servers` returns 400 when the effective `tools` list, including tools inherited from the agent, contains an `mcp_toolset` entry that references one of the agent's MCP servers.

Fix both in the same request: override `tools` to drop those entries, and clear `mcp_servers`. In this Python example, `tools_without_mcp` is the full list of tools to keep, minus the `mcp_toolset` entries:

```python
session = client.beta.sessions.create(
    agent={
        "type": "agent_with_overrides",
        "id": agent.id,
        "tools": tools_without_mcp,
        "mcp_servers": [],
    },
    environment_id=environment_id,
)
```

The list must be complete, because a `tools` override replaces the agent's tools without merging. The change affects only this session.